**Expiring links and "Untitled" labels in my citations**

*Our storage layer hands out temporary links, and I use them as `source`. Titles default to "Untitled", and each manual is one huge string. Does that matter?*

All three show up in your output. A Claude API citation of a `search_result` block carries the `source` and `title` you supplied, so use a clear, permanent URL like `https://docs.company.com/api-guide` and a descriptive title like "API Documentation". For the manual, break long content into logical text blocks within the `content` array, for example one each for authentication, rate limits and error handling. A citation's `cited_text` contains whole blocks, so smaller blocks give Claude finer boundaries, while a single block makes every citation return the full text.